**Q: I pulled last week's Claude cost twice and got different numbers. When are the figures final?**

Not until about 7 days after the end of the calendar month the usage falls in. The beta Get Cost By Dimension endpoint (`GET /v1/organizations/analytics/cost`) can revise values as late events arrive and reconciliation runs, so values for October 1 can change until about November 7.

Freshness is a separate matter. Data typically refreshes every 4 hours, and `data_refreshed_at` in the response is the RFC 3339 timestamp of the export that served it. Anything after that watermark is incomplete, so set `ending_at` to that value or earlier for stable results. If no export yet covers any part of your range, `data_refreshed_at` is null and `data` is empty.